**Two ways to give Claude a CSV or Markdown file as text**

A .csv or .md file needs no conversion before Claude reads it, since it is plain text already. One route is to read the file and put its content straight into a Claude Messages API message. The other is to store it with the Files API, which returns an ID for use in later requests. On that second route, state the content type explicitly as `text/plain`, as this Python call does:

```python
import anthropic

client = anthropic.Anthropic()
uploaded = client.files.upload(
    file=("sales.csv", open("sales.csv", "rb"), "text/plain"),
)
print(uploaded.id)
```